# Incident review: false alarms from a monitor on Claude API thinking streams

**Background.** A monitor watched streamed Claude API responses and paged the on-call engineer about anomalies in thinking blocks, which carry Claude's reasoning. All four alert rules fired on normal traffic.

**Rule 1, "block is empty."** It triggered on any event like this one:

```sse
event: content_block_delta
data: {"type":"content_block_delta","index":0,"delta":{"type":"thinking_delta","thinking":""}}
```

Such a delta can appear in a block that also has text, so it proves nothing about the block. The `display` setting matters too. With `"omitted"`, at least one empty-string delta is sent. With `"updates"`, reasoning blocks carry empty strings and progress update blocks carry the text. With `"titles"`, each event containing text holds one thinking title. With `"summarized"`, the events hold the summary.

**Rule 2, "chunk size spike."** Large pieces of thinking text between small ones are expected, since the stream handles content in batches.

**Rule 3, "summary is late."** Whether a summary streams while Claude thinks or follows the end of the reasoning depends on the model. On Claude Opus 5.6 and Claude Sonnet 5.6, it follows.

**Rule 4, "detail dropped."** Summaries from Claude Opus 4.6, Claude Sonnet 4.6, Claude Opus 4.5 and Claude Haiku 4.5 are more detailed in the first few lines than later on.

**Replacement check.** The monitor now verifies event order within a `thinking` block: `thinking_delta` events, then exactly one `signature_delta` carrying the encrypted full thinking, then `content_block_stop`. The application itself builds its final message with the SDK's helper, so that no block loses its signature.